**Someone uploaded a new version of one of our skills on Claude Platform on AWS even though their role is denied `CreateSkill`. Is that a bug?**

No, that's the intended mapping. `CreateSkill` covers only `POST /v1/skills`, the call that makes a brand-new skill. Adding a version with `POST /v1/skills/{id}/versions` and removing one with `DELETE /v1/skills/{id}/versions/{version}` both belong to `UpdateSkill`. Likewise, `DeleteSkill` covers only `DELETE /v1/skills/{id}`.

Broadening your deny to `aws-external-anthropic:Create*` would change nothing for versions, since `UpdateSkill` doesn't match that pattern. To block every write route under `/v1/skills`, the IAM policy must deny three actions: `CreateSkill`, `UpdateSkill` and `DeleteSkill`.